A backend developer at a logistics firm has been polishing the closing paragraphs of a long prompt to Claude for days, adding reminders and caveats at the end, yet the answers still wander. She has never touched the opening sentence, which reads like a greeting followed by background chatter.

The Claude Academy course "Claude with Amazon Bedrock" points her to the other end of the prompt. It teaches that the first line is the most important part of the whole request, because it sets the stage for everything that comes after it. Getting that line right can dramatically improve results.

Her next edit should therefore be the opening line. She replaces the chatter with a plain statement of Claude's task, phrased as an instruction that begins with an action verb such as "Write," "Create," or "Generate."